A brewery's developer assumes that tools run by the company's own app stay inside the building, so she plans to wave them through and inspect only the rest. She also defines a record with five required descriptive fields per tool.

In Inference hooks, a Claude Enterprise feature, each `tool_use` block in a tool call frame carries a `tool_info` object, and both assumptions misread it. The object tells her AI security server who runs or provides the tool. It says nothing about what the tool can reach, so it can't tell her that a call stays local.

Only `type` is present on every tool. A field that doesn't apply or isn't known is left out, never sent as `null`, so this is a complete `tool_info`:

```json
{"type": "client"}
```

Her record should require `type` and treat `tool_type`, `toolset_name`, `origin`, and `verified_origin` as optional.